**Q: I got partway through hooking GitHub up for a Claude project, got pulled into a meeting, and now I honestly can't remember which part I skipped. Is there a way to tell?**

Yes, the product tells you. GitHub setup for Claude Projects (public beta on Pro, Max, Ultra, Team, and Enterprise plans) has three steps: connecting your GitHub account, installing the Claude GitHub App on the project's repositories, and authorizing SSO for organizations that enforce it. When one is incomplete, both the **New project** dialog and the project page name the missing step and link to where you finish it.

Follow that link and complete the step. Then click **Check again** if the dialog offers that button.